An IT specialist is preparing laptops for a web agency and wants Claude Code to start straight on the company's LLM gateway with no login request. On a test machine, curl reaches the gateway but Claude Code still asks for a login.

The credential must be somewhere Claude Code reads before its first-run setup. For `ANTHROPIC_AUTH_TOKEN` there are three such places: a shell export, the `env` block in the user's `~/.claude/settings.json`, and managed settings. A project's settings files don't qualify in interactive sessions, because their `env` block applies only after the first-run wizard and trust prompt.

```bash
export ANTHROPIC_AUTH_TOKEN=your-gateway-token
```

If the gateway reads the `x-api-key` header, the specialist instead adds the `apiKeyHelper` setting, a command that produces the key, to `~/.claude/settings.json` or managed settings.